`POST /api/v2/logs/analytics/aggregate` buckets Datadog logs by facet, according to the datadog-api skill in Anthropic's claude-tag-plugins repository. Its body combines `filter`, `compute` and `group_by`, and `compute` entries look like `{"aggregation":"count"}` or `{"aggregation":"avg","metric":"@duration"}`. A grouping example:

```json
{"facet":"service","limit":10,"sort":{"aggregation":"count","order":"desc"}}
```

The aggregation functions are `count`, `cardinality`, `avg`, `sum`, `min`, `max`, `median`, `pc75`, `pc90`, `pc95`, `pc98` and `pc99`.